Dmitri, a desktop engineer at a hotel chain, turned on the **Require this organization in Claude Desktop** switch in the Enterprise Admin Console. Most laptops now show the **Switch and restart** prompt with no way to dismiss it. A batch of front-office machines shows nothing, and he suspects a bug.

Those machines carry a managed profile, the configuration pushed by device management, and that profile sets an inference provider. Claude Desktop doesn't show the switch prompt on a device whose managed profile sets an inference provider or bootstrap keys, as long as the app is open on the profile's configuration. The switch being on doesn't change that. Before troubleshooting further, Dmitri should check each silent device's profile for an inference provider or bootstrap keys, since either one explains the missing prompt.